**Q: Which split tells me that a Claude eval hill-climb has stalled, train or test? And which one do I dig through afterwards?**

A: Test for the signal, train for the digging. In `/claude-api hillclimb`, the trigger is two or three consecutive rounds in which the test score hasn't cleared the noise band, the range of movement that can't be told from chance, despite changes that should have helped. At that point you stop iterating on content and spend one round categorizing failures by root cause. That round examines every remaining failure in the train split, the cases whose transcripts get read while iterating. The test cases supply the score that raised the alarm.